**A homemade pause tool named `wait`**

Months ago, a developer of a smart greenhouse controller wrote a small custom tool called `wait` that sleeps between sensor readings. Now she adds slow soil analyses that report "running" first and finish later. The Claude Messages API says the request needs an entry for the wait tool, although a tool with that name is right there in `tools`.

Async tools rely on the platform's own wait tool, and a custom tool named `wait` doesn't count as it. The wait tool's name is always `wait`, so keeping both would give two tools one name and trigger `Tool names must be unique`.

The order of the fix matters:

1. Rename the custom tool, for example to `pause_sensors`.
2. Rename its earlier calls in `messages` to match.
3. Add the wait tool to `tools`.